**Q: Agent SDK quickstart: what does it build, and is it TypeScript only?**

It isn't limited to TypeScript. The Claude Agent SDK quickstart lets you build your first working agent in either TypeScript or Python, and it includes the setup steps. The agent you end up with finds bugs in a sample file and fixes them. It is one of the two suggested first steps for people who haven't built anything with the Agent SDK yet. The other is Hello World, a minimal project in the `claude-agent-sdk-demos` repository, and that one is TypeScript. A Python developer starting from zero should therefore pick the quickstart.